**`BetaServiceAccountWorkspaceMember`**

`BetaServiceAccountWorkspaceMember` is the object that the Claude API's beta Get Service Account Workspace Member endpoint returns. It describes one service account's membership in one workspace. An example 200 response holds six fields, with `type` set to `"service_account_workspace_member"`:

```json
{
  "created_by_actor_id": "created_by_actor_id",
  "implicit": true,
  "service_account_id": "service_account_id",
  "type": "service_account_workspace_member",
  "workspace_id": "workspace_id",
  "workspace_role": "workspace_admin"
}
```

The ID values above are placeholders, and `workspace_role` gives the account's role in that workspace.